**My HTTP library reserializes JSON. Could that be why the retry doesn't match?**

*It sorts keys and strips indentation. Claude says my fallback credit retry differs from the refused request, and I log only the payloads.*

Reserialization isn't the cause, because key order and whitespace don't matter to the match. The gap is in your logging. For fallback credit (beta, header `fallback-credit-2026-07-01`), where a token from a refusal is redeemed by retrying on another model, capture four things:

- the refused request's body
- the retry's body
- the refused request's `anthropic-beta` header
- the retry's `anthropic-beta` header

The headers count because a beta present on only one request can fail the match with the same message as a body difference. Check too that your code didn't remove thinking blocks.